Treating a file in version control as the single authority over Claude's GitHub access in Slack runs into a limit. After a pipeline pushes the file's entries, a colleague can edit the same entries in claude.ai, and that edit stands because it came later. The next push is then the later change and replaces each list that it sends. No lock is available to prevent this for a Claude Tag Bundle's write access list and read-only list, which Claude Enterprise organizations manage from code through the beta Claude Tag API.